After receiving a Claude Enterprise file from the Compliance API's file content endpoint, a client can compute the MD5 digest of the bytes, encode it in base64 following RFC 1864, and compare the result with a value the response already carries. That value is the `Content-MD5` header. The body always arrives with `Transfer-Encoding: chunked`, and the MIME type recorded for the stored content is in `Content-Type`, though an extracted-text document can keep its original format there.